Priya runs application security at a logistics firm. On Monday she notices that a Claude Security scan project seems to be covering different code than it did last week, and she has been asking around in chat to learn who touched the setup.

The Claude Compliance API's activity feed records this kind of edit. When a repository's scan settings, such as its branch or directories, are changed in a Claude Security scan project, the feed logs a `claude_security_scan_project_asset_updated` activity, returned as a `ClaudeSecurityScanProjectAssetUpdated` object. She can filter for it:

```
GET /v1/compliance/activities?activity_types[]=claude_security_scan_project_asset_updated
```

Four fields are required on each one: `actor`, `asset_id` for the repository, `scan_project_id` for the scan project that the repository belongs to (for example "spj_..."), and `workspace_id`. Priya matches `scan_project_id` to her project, reads `actor`, and keeps paging until `has_more` is `false`.